**All four share callbacks in the Zoom Video SDK for Windows have the same three parameters, so I can copy one signature for the lot, can't I?**

Only for three of them. On the callback interface `IZoomVideoSDKDelegate`, `onUserShareStatusChanged`, `onShareContentChanged` and `onShareContentSizeChanged` each take an `IZoomVideoSDKShareHelper*`, an `IZoomVideoSDKUser*` and an `IZoomVideoSDKShareAction*`. The exception is `onFailedToStartShare`, which has no share action parameter and takes only the share helper and the user. The Windows API reference in the partner-built Zoom plugin of Anthropic's knowledge-work-plugins repository shows the two shapes:

```cpp
virtual void onUserShareStatusChanged(IZoomVideoSDKShareHelper* pShareHelper,
                                     IZoomVideoSDKUser* pUser,
                                     IZoomVideoSDKShareAction* pShareAction) = 0;
virtual void onFailedToStartShare(IZoomVideoSDKShareHelper* pShareHelper,
                                 IZoomVideoSDKUser* pUser) = 0;
```